# How to Build a Minimal `joinSession` Config for Zoom Video SDK in React Native

This how-to follows the minimal example in the Video SDK React Native skill of the Zoom plugin, a partner-built Claude plugin kept in the anthropics/knowledge-work-plugins repository on GitHub. Building the join config, the settings object for the session, is the second of four steps. Before it, the backend signs a Video SDK JWT (JSON Web Token). After it, the app calls `joinSession`, and event callbacks then drive the UI state.

**Name the session and the user.** Set `sessionName` and `userName`. The plugin's example uses `'my-session'` and `'Mobile User'`.

**Add the token.** Put the Video SDK JWT in `token`.

**Configure audio.** Audio settings sit in a nested object rather than at the top level: `audioOptions: { connect: true, mute: false }`.

**Configure video.** Video has a nested object of its own: `videoOptions: { localVideoOn: true }`.

**Set the idle timeout.** The field `sessionIdleTimeoutMins` takes a number of minutes, and the example gives it 40.

**Make the call.** Pass the finished object to `zoom.joinSession` and await it:

```ts
await zoom.joinSession({
  sessionName: 'my-session',
  token: '<VIDEO_SDK_JWT>',
  userName: 'Mobile User',
  audioOptions: { connect: true, mute: false },
  videoOptions: { localVideoOn: true },
  sessionIdleTimeoutMins: 40,
});
```

Those six keys make up the whole minimal shape. Once `joinSession` has been called, the flow reaches its last step, in which the app's UI state follows the event callbacks.